Suppose a piece of logic appears in several places in the Anthropic SDK for Ruby and a change repairs only one copy: the reviewer marks that as Important. The same level applies to a change in behavior that arrives without a test that fails on the old code and passes on the new. Both findings are listed in the REVIEW.md file of anthropics/anthropic-sdk-ruby.